**Comparison: Intended Use and Limits of Three Skills in Google Analytics Skills – Automations.app**

Google Analytics Skills – Automations.app appears in the Claude marketplace under Data, APIs and Databases. It holds the Verified developer tier, which means that Anthropic has verified the identity of its developer. Several of its skills for GA4 (Google Analytics 4) are described with both an intended use and a limit, and the table sets three of them side by side.

| Skill | What it does | Intended use | Limit |
|---|---|---|---|
| `ga4-attribution-comparison` | Explains differences among GA4 event attribution, session acquisition, first-touch acquisition and Ads reporting | Reconciling credit | Not for equating platform conversions |
| `ga4-bigquery-reconciliation` | Plans aggregate GA4 BigQuery export queries, then reconciles export metrics with the GA4 interface or Data API | Read-only comparison | Not for changing export configuration |
| `ga4-events-and-key-events` | Audits GA4 event counts, taxonomy, parameter availability and key-event trends | Diagnosing count changes or drafting measurement specifications | Used without changing settings |

The limits are of two kinds. For the BigQuery skill and the events skill, the limit concerns action: the first leaves the export configuration alone, and the second leaves settings as they are. The attribution skill's limit concerns interpretation instead, since an account of why four views assign credit differently is not to be used to treat platform conversions as equivalent.

The skills also differ in what they examine. The BigQuery skill places export metrics beside the interface or the Data API, the attribution skill looks across four attribution and acquisition views, and the events skill inspects the events themselves.